**I found the system card for Claude Fable 5.1, but I've searched all over and can't find a separate one for Claude Mythos 5.1. Was it never released?**

You already have it. Claude Fable 5.1 and Claude Mythos 5.1 share a single system card, Anthropic's write-up of safety evaluations and deployment decisions, and both model names appear in its address:

https://www.anthropic.com/claude-fable-5-1-mythos-5-1-system-card

The two models are closely related. Claude Mythos 5.1 offers the same capabilities as Claude Fable 5.1 and has the same specifications and pricing, but it is available only to organizations verified through Anthropic's verification programs, such as the Cyber Verification Program. Whichever of the two models you use, that one document is the system card to read.